Every Monday, a school administrator sets an alarm to remind herself to open Claude and request the same inbox summary. On mornings when she is away from her desk, it doesn't get done.

Scheduled tasks in Claude replace the alarm. She asks Claude to run a task on a schedule, stating what to do and when, such as a summary of her inbox every Monday morning. Another example is "Every weekday at 8 AM, summarize new messages in my team's Slack channels."

Scheduled tasks can run in the cloud, so they keep going when her computer is off. Tasks that use files or apps on her computer are different, because those need Claude Desktop open. For the inbox or Slack, she connects the app, such as Gmail, Microsoft 365, or Slack, in Customize > Connectors.